**Why a raw Zoom frame is 1.5 bytes per pixel**

One raw video frame needs width × height × 1.5 bytes, according to the partner-built Zoom plugin's zoom-meeting-sdk-windows skill for the Zoom Meeting SDK for Windows. A full-resolution Y plane accounts for width × height of that. The remainder is split between U and V, each a quarter of the Y plane's size because both dimensions are halved. This layout is the YUV420 format known as I420.

```cpp
int width = data->GetStreamWidth();
int height = data->GetStreamHeight();
size_t ySize = width * height;
size_t uvSize = ySize / 4;
// Total size: width * height * 1.5 bytes
```